# Reference card: cache reads and writes after a change of duration

A conversation on the Claude Messages API can hold prompt cache entries written at 5 minutes or at 1 hour. This card lists what a request did when its duration differed from the earlier ones. Anthropic measured it on October 21, 2026, on Claude Fable 5.1, Claude Opus 5.5, Claude Sonnet 5.5 and Claude Haiku 5.5, with no tools, adaptive thinking, `high` effort, a cache breakpoint on the system prompt, and automatic caching or an explicit breakpoint on the last block.

| Cached at | Request | Result | Count |
| --- | --- | --- | --- |
| 5 minutes | First 1-hour request, adds a turn | Reads nothing, writes the whole prompt at the 1-hour price | 55 of 55 |
| After that write | Next 1-hour request | Reads everything | 36 of 36 |
| 5 minutes | 1-hour request, adds nothing | Reads the 5-minute entries | 31 of 31 |
| After that read | Same request 8 minutes later | Reads nothing | 12 of 12 |
| 1 hour | 5-minute request | Reads everything, writes only its new turn | 12 of 12 |

One exception softens the first row: a system prompt cached at 1 hour from the first request was still read (12 of 12).

At just over 100,000 tokens, with `max_tokens` at 16, list prices gave these costs in USD:

| Model | First 1-hour request adding a turn | Turn that read the cache |
| --- | --- | --- |
| Claude Fable 5.1 | $2.01 | $0.026 |
| Claude Opus 5.5 | $0.80 | $0.020 |
| Claude Sonnet 5.5 | $0.40 | $0.010 |
| Claude Haiku 5.5 (long context prices) | $0.10 | $0.005 |